Four choices go to the attorney when a legal research tool turns up little on a forum's privilege rule or doctrine. The query can be broadened, another research tool can be tried, the web can be searched, or the `[UNCERTAIN]` marker can be left in place and the work stopped. Anything found on the web carries the tag `[web search — verify]` and needs checking against a primary source before reliance. Claude is directed to present this menu and ask which the attorney wants by the privilege-log-review skill in Anthropic's litigation-legal plugin, part of the claude-for-legal repository.